Stress-testing one's thinking before writing code, working in red-green-refactor loops, reviewing code on two axes, building a shared vocabulary and turning conversations into actionable work items are the practices that one Claude marketplace plugin says it enforces in place of "vibe coding". Its own names for them are grilling sessions, test-driven development, dual-axis code review, domain modeling and spec/ticket generation. The plugin making this claim is Matt Pocock's Skills.